**A list of plugin names after installing from a repository address**

When Claude Code answers an install from a git address with several names, the repository contains more than one plugin. Choose among them with a follow-up command, `/plugin install <plugin>@<marketplace>`. A single-plugin repository needs no second step: the plugin goes in at user scope, unconfirmed, and `/reload-plugins` is run for you, which is why you should review the repository's source first. Both outcomes belong to the git-address form of `/plugin install` in terminal sessions, available from v2.1.337:

```text
/plugin install your-org/deploy-helper
```